# Glossary: agent terms in the Anthropic Terraform provider

These entries cover Claude Managed Agents as the Anthropic Terraform provider manages it. Resource types with `beta_` in their names call a beta API.

**Agent version.** A published state of an agent. Each change to the agent produces one. The `version` attribute begins at 1 and climbs whenever an apply changes the agent.

**Session naming an ID only.** A session that identifies its agent by ID and nothing more. It uses whichever version is the latest.

**Session naming a version.** A session that supplies a version along with the ID. It remains on that version after later applies publish newer ones.

**Subagent list.** `subagents.enabled.predefined_agents`, inside the `multiagent_20261001` object of an agent's `multiagent` argument. It holds the agents to which this agent can hand work.

**Workflow list.** `workflows.enabled.predefined_agents`, in the same object. It holds the agents that a workflow can use. The two settings are written alike:

```hcl
subagents = { enabled = { predefined_agents = [...] } }
workflows = { enabled = { predefined_agents = [...] } }
```

**Bedrock types.** The three resources, each with data sources, for Claude Managed Agents on Amazon Bedrock: `anthropic_beta_bedrock_agent`, `anthropic_beta_bedrock_memory_store` and `anthropic_beta_bedrock_memory`.

**Destroy on Bedrock.** Running `terraform destroy` there archives an agent, and the archiving is permanent. A memory store or a memory is deleted. Bedrock agents and memory stores have deletion protection, the `deletion_protection` argument that makes the provider return an error in place of destroying or replacing a resource.

**`workspace_id` on Bedrock.** A provider block argument that, on this platform, names an Amazon Bedrock project.